**We've been building on the Claude API for a while, and our logs show a steady trickle of tool calls that fail our validation. Sending errors back works, but can we cut these off at the root?**

Two changes to the tool definition help. First, look at the descriptions. The usual cause of an invalid call is that Claude lacked the information needed to use the tool, so while you develop, expand each tool's `description` with more detail about what it does and what its parameters mean.

Second, enable strict tool use by adding `"strict": true` to the tool definition. With it on, every call that Claude completes conforms to the tool's `input_schema`, the JSON Schema object that defines the tool's expected parameters.